**Q: I keep seeing CREparser Deal Review in the Claude marketplace. What does it actually do?**

It's a plugin for reviewing commercial real estate deal documents. The Claude marketplace listing names five kinds of document that it handles: rent rolls, T12s (the listing calls these T12 operating statements), offering memoranda, loans and leases. The stated purpose is screening and due diligence on a deal. If you have an offering memorandum, a rent roll and a stack of leases for a property you're considering, those are the materials CREparser Deal Review is meant to go through. You add it from its marketplace page with the "Add to Claude" button.